**Is Claude Code adoption data available over an API? I'd like to feed it into our internal dashboards.**

Yes. The Claude Code Analytics API, which Anthropic launched on September 10, 2025, gave organizations programmatic access to usage metrics for Claude Code. Three kinds of data were named at launch: productivity metrics, tool usage statistics, and cost data.

Plan your dashboard around the granularity. The metrics were described as daily and aggregated, which fits a job that pulls figures once a day and charts trends over weeks or months. If someone on your team asks what Claude Code costs the organization, or how much its tools are being used, the Claude Code Analytics API is the interface that was released for those questions.